**When a file's outcome differs from the Inference hooks failure setting**

A refused file in a Claude Enterprise organization doesn't always mean that Inference hooks are set to fail closed: certain failures refuse files whichever option is chosen, even when the beta file checks are off. The reverse occurs when Anthropic is unable to read whether the organization is permitted to use Inference hooks. The file then passes with no check and no organization size limit, despite **Block the request**. Outside these cases, a missing verdict means refusal under **Block the request** and passage under **Allow the request**, the two **Failure handling** policies.